**Q: Reviewing `forceHotReloadPrompt` in Claude Code for our security team. Where are the gaps?**

The `sec-default` README lists known limits for this option, which asks before mods Claude writes load. The question goes through `$.ui.ask`, so a person's own mod already loaded, or a host, can answer it. The yes sits in a file under the plugins directory that anything running as the person can write, including Claude's Bash and Write tools in bypass and in auto while its classifier runs.

It covers only mods in the session's dev-mods folder, known by its path. What Claude runs through Bash is outside it. So is a mod written into a `--plugin-dir` or other hot-reload folder, or into the installed-plugins store with a registry entry. If `sec-default`'s own module fails to load, mods load unasked.